# Administrator's note: where Claude Sheets runs and which data controls apply

Claude Sheets, the spreadsheet built into Claude, is a beta product on Pro, Max, Ultra, Team, and Enterprise plans. Owners and Primary Owners on Team and Enterprise plans turn it on or off in Organization settings > Artifacts, under Templates. Team plans start with it on, Enterprise plans start with it off, and artifacts must also be enabled for the organization. Three further points determine who can use it and on what terms.

**Platforms.** People reach Claude Sheets on the web, on desktop, in Claude for iOS, and in Claude for Android. Claude Code is not on that list: Claude Sheets isn't available there.

**HIPAA-ready configurations.** An organization set up with a HIPAA-ready configuration can't use Claude Sheets yet.

**Zero data retention (ZDR) for Claude Code.** This case differs from the HIPAA-ready one, because the feature remains usable. Members of an organization that has ZDR for Claude Code can work with Claude Sheets in chat and in Cowork. The zero data retention arrangement does not extend to Claude Sheets, however, and Claude Sheets stays unavailable inside Claude Code itself.

| Organization's setup | Claude Sheets (beta) |
|---|---|
| HIPAA-ready configuration | Not yet available |
| ZDR for Claude Code | Available in chat and Cowork, not covered by ZDR, not available in Claude Code |

Once Claude Sheets is on for an Enterprise organization, custom roles can restrict it to specific groups.